**Q: Looking over the Jobber plugin for Claude, my impression is that the create and update tools cover only clients, properties, and requests. Have I got that right?**

Yes, that matches the tool list on the plugin's Claude marketplace listing. It shows a create tool and an update tool for each of those three record types. For clients there are `create_client` and `update_client`. For properties there are `create_property` and `update_property`. For requests there are `create_request` and `update_request`. Those six are the only create and update tools among the 20 listed. The other record types named in the Jobber plugin's tool list, which are invoices, jobs, quotes, and visits, appear only in get and search tools.